`resources/directory/read` is the optional method of the Model Context Protocol (MCP) Skills Extension, defined in SEP-2640 (created 2026-04-23, Final status). It lists the direct children of a directory resource. Agents use that listing for scoped navigation of a skill's supporting files, the material that sits beside `SKILL.md` in the skill's directory. A server can declare the extension without it, whereas `skills/list` and `skills/get` are implemented by every declaring server.